Month end has arrived for the volunteer treasurer of a community choir. A document is missing a line, the journal needs another line, a receipt has to be attached, and some old labels should come off a record. She wants to know whether these small edits are within reach of stub, the plugin that the Claude marketplace lists as "Super simple AI native accounting."

The tool list for stub includes four names that correspond to her jobs:

```
add_document_line
add_journal_line
attach_file
clear_entity_tags
```

The first two names refer to adding a line, to a document in one case and to a journal in the other. The third refers to attaching a file, and the fourth to clearing an entity's tags. According to its listing, stub makes any operation that is possible in its application possible by AI via MCP.